Two requests land on Dmitri's desk the same morning. The CFO of his software company wants the full set of statements compared with the prior period. The head of sales wants to know what caused the miss against plan. Dmitri has the Finance plugin in Claude Cowork and needs to choose the right skill for each.

For the CFO he runs `/financial-statements`. That skill generates the income statement, balance sheet and cash flow statement, with period-over-period comparison and variance analysis.

For the head of sales he runs `/variance-analysis`. That skill decomposes financial variances into their drivers and supplies narrative explanations and waterfall analysis.

Both skills deal with variances, so the deliverable decides: `/financial-statements` produces the three statements, and `/variance-analysis` breaks a gap down into what drove it.